**Our agents use several models, but self-hosted Claude Managed Agents has just one gateway URL setting. Do I need a separate URL per model?**

One `inference.gateway.url` (`CMA_INFERENCE__GATEWAY__URL`) is what you configure, and its shape follows `inference.gateway.format`, the request format that your gateway accepts. That format is `anthropic-messages`, `bedrock-invoke`, or `vertex-raw-predict`.

For `bedrock-invoke` and `vertex-raw-predict`, write `{model}` at the spot where the model ID belongs, which lets one URL cover every model. The Vertex format adds a rule: the address has to finish with `/{model}:rawPredict`.

```yaml
inference:
  provider: gateway
  gateway:
    format: vertex-raw-predict
    url: "https://gateway.example.com/models/{model}:rawPredict"
```

The `{model}` placeholder is defined for those two formats only. Both settings are required with the `gateway` provider and have no default.